**Q: We're rolling out Claude Desktop on 3P and I'd like some say over which models people see and start with. What are my knobs?**

Six managed-configuration keys deal with model selection in Claude Desktop on 3P (third-party). Each is shown here with its name in the app:

- `modelDiscoveryEnabled`: Model discovery
- `inferenceModels`: Model list
- `deniedModels`: Disabled models
- `modelPrefer1mContext`: Use 1M wherever it's available
- `defaultModelEffort`: Default model effort
- `alwaysStartWithDefaultModel`: Always start with the default model

Look for them under the Connection category rather than Capabilities. All six also work with the Admin Console, in addition to the default routes of an MDM profile, the local configuration file or a bootstrap server, which apply unless a key's own label says otherwise.